**Q: What counts as an acceptable formative check in an ELA plan from `k12-lesson-differentiation`?**

The `k12-lesson-differentiation` skill requires two elements in the plan's Formative Check. The first is a mid-lesson checkpoint during reading or writing work time that names a specific trigger or artifact, such as collecting two student samples after the annotation task. "Circulate and observe" does not pass.

The second is an exit ticket with explicit sort criteria, stating what a student must produce or demonstrate in that particular lesson to land in Got it, Almost there or Needs re-teaching. One example criterion for Got it is naming the central idea and citing two pieces of text evidence. Generic bucket labels without lesson-specific criteria do not pass.